**Fullscreen mode and the managed settings prompt in Claude Code 2.1.224**

Fullscreen mode in Claude Code 2.1.224 keeps the full pre-compaction history in scrollback even after a conversation has been compacted repeatedly; earlier versions kept only the most recent interval. The same release changed the managed settings approval prompt. It no longer re-appears after a user logs in again or switches organizations, as long as the organization's settings are unchanged.